**A colleague raised the cap on her running Managed Agents session with no trouble. When I tried to put a budget on mine, I got a 400. What's the difference?**

Most likely her session was created with a budget and yours was not. In Claude Managed Agents (beta), the spend cap known as a session budget can be attached only at the moment the session is created. Adding one to an existing session that has none is rejected with a 400 error. A session that already has a budget is more flexible: its cap can be changed or removed at any time. If you want a ceiling on this work, create a new session and pass `budget` in the create call.